**Review questions: Anthropic's post "Giving companies more control over their AI agents, with NVIDIA"**

*When was the post published, and what prompted it?*
It is dated September 28, 2026, the day NVIDIA announced its Open Agent Safety Platform.

*What is the Open Agent Safety Platform?*
Anthropic describes it as "an open software platform and reference system design for strengthening AI security." The announcement was NVIDIA's. Anthropic said its own part was a collaboration with NVIDIA to bring additional layers of security and control to the agent stack.

*Which Anthropic product does the post cover?*
It covers Claude Managed Agents, Anthropic's APIs for building and deploying agents. The post said the product was available on the day of publication.

*How long can a Managed Agents session run, and what does a disconnection do to it?*
Long-running sessions operate autonomously for hours. Their progress and outputs persist even through disconnections.

*What does multi-agent orchestration mean in Managed Agents?*
Agents can spin up other agents and direct them. The purpose is to parallelize complex work.

*How does Notion use Managed Agents?*
Notion lets teams hand work to Claude without leaving their workspace. Dozens of tasks can run in parallel while people work on the results together.

*Is Notion's use limited to engineers?*
No. Engineers use it to ship code, and other employees use it to produce websites and presentations.